In March 2027, a backend developer finds that Claude keeps stopping to ask permission during work that it used to do unattended. A notice at the top begins `Auto mode can't check actions in this session`. She uses a Code session in Claude Desktop 19.9903.1 on an LLM gateway.

Claude Code's built-in safety check ends for all organizations on February 16, 2027. From then on, in Claude Desktop 19.9903.1 or later, a Code session that would have switched from the model provider's review to the built-in check shows this notice. That includes a session on an SSH host. Code then asks the user to approve each action that needs a review, and the action waits for the answer, so she has to respond for the work to proceed. Where Auto mode block rules are set, Code refuses these actions instead, because only a safety check can apply the rules.